A seed bank catalogs donated samples with an agent on Claude Managed Agents. Its developer searches the agent definition for somewhere to configure reasoning and finds nothing. She also built a log viewer with a column for Claude's thoughts, and the column stays empty.

Both results are by design. In Managed Agents, thinking, Claude's reasoning before it answers, is always on, and an agent has no `thinking` field. To get deeper or lighter reasoning, she sets effort on the agent's model. Effort changes how readily and how deeply Claude thinks.

A session does report thinking, through `agent.thinking`, one of the session events. That event contains no text, so there is nothing to copy into the column. The log viewer can mark that thinking took place each time the event arrives.